To learn whether the preconditions of each scan finding apply, you can have Claude mark them as `met`, `not met`, or `not shown`, judged by what it read while drafting your threat model. This option depends on having a scan report when you run the Claude Security plugin's `/claude-security:threat-model` command in Claude Code. If you choose it, the result lands in the report's folder as `CLAUDE-SECURITY-PRECONDITIONS.md`.